**Routine actions keep getting blocked in auto mode**

If the classifier model that reviews actions in Claude Code's auto mode keeps stopping ordinary work, an administrator can tell it which repos, buckets, and services are trusted by adding them to the `autoMode.environment` setting. To see the rule lists that ship with Claude Code, you can have the CLI output them in JSON form by running this:

```bash
claude auto-mode defaults
```